**Does the Zoom plugin for Claude include anything that tells me which OAuth scope each Zoom API call needs?**

Yes. The Zoom plugin, found at `partner-built/zoom-plugin` in Anthropic's knowledge-work-plugins GitHub repository, has an OAuth skill with a reference file named `granular-scopes.md`. The file is a set of tables that pair each Zoom API endpoint with its granular OAuth scopes, the permission strings listed for that endpoint. Its stated origin is Zoom's developer documentation at `developers.zoom.us/docs/integrations/oauth-scopes-granular/`. The tables are grouped by product, and the products covered include Zoom Calendar, Zoom Clips and Zoom Commerce. Within the plugin directory, the path is `skills/oauth/references/granular-scopes.md`.